GitHub hosting is one of the ways to share a Claude plugin, which is a group of files teaching Claude a specific job. Its benefit is that teammates can get the author's updates. Sharing does not happen automatically in Claude, so the author has to choose a method, and the alternatives include sending a `.plugin` file, having an admin provision the plugin across the organization, or using Share on Team and Enterprise plans.